The vendor-check skill belongs to the Legal Productivity Plugin in Anthropic's GitHub repository anthropics/knowledge-work-plugins. It checks the status of existing agreements with a vendor across the systems that are connected: contract lifecycle management (CLM), customer relationship management (CRM), email, document storage and chat. The result is a consolidated view of the legal relationship with that vendor, including a gap analysis of missing agreements and a list of upcoming deadlines.